**I built an MCP server last year with session IDs and a GET stream. Isn't that still how Streamable HTTP works?**

That describes the earlier shape. Model Context Protocol (MCP) versions `2025-03-26` through `2025-11-25` used Streamable HTTP with four mechanisms:

- Servers could assign a session through the `Mcp-Session-Id` header, terminated with HTTP DELETE.
- Clients could open a standalone Server-Sent Events (SSE) stream with HTTP GET to receive server-initiated messages.
- Servers could send JSON-RPC requests on SSE streams.
- Streams were resumable through `Last-Event-ID`.

Revision 2026-07-28 includes none of them. In that revision the MCP endpoint accepts POST, server-to-client interactions are embedded in results as input requests, and long-lived change notifications arrive on the response stream of a `subscriptions/listen` request.